Adding a federation issuer to an organization is a POST to /v1/organizations/federation_issuers, and a GET on that path lists the issuers. For one issuer, GET on /v1/organizations/federation_issuers/{federation_issuer_id} reads it and POST changes it. The Anthropic Python SDK returns a `FederationIssuer` for the add, read and change requests and `SyncPageCursor[FederationIssuer]` for the listing. Although the URL uses the single segment `federation_issuers`, the SDK nests the methods `create`, `list`, `retrieve` and `update` under `client.organization.federation.issuers`.

```python
# client: SDK client; params: request parameters
issuers = client.organization.federation.issuers.list(**params)
one = client.organization.federation.issuers.retrieve(federation_issuer_id)
```